**One active sign-in in Claude Code**

Only one sign-in is in use in Claude Code at any moment. This matters to organizations whose developers already log in with Claude for Teams or Enterprise and that then add a self-hosted gateway in front of their cloud model provider. The new sign-in does not stack on top of the existing one. When a developer signs in through Claude apps gateway, that sign-in takes the place of the Teams or Enterprise login.